**Should every webhook event wake a self-hosted Managed Agents worker?**

*My plan was to drain the queue on any verified delivery and return an error for event types I don't recognize. Good idea?*

Anthropic's sample Python handler for self-hosted Claude Managed Agents workers (beta) does neither. After verifying the payload, it reads `event.data.type`. Only `session.status_run_started` begins queue processing. Every other type gets a 200 response with the status "ignored":

```python
event = client.beta.webhooks.unwrap(raw.decode(), headers=headers)
if event.data.type != "session.status_run_started":
    return {"status": "ignored"}, 200
```

Notice that the type is read from `event.data`. The full handler also wraps the `unwrap()` call to catch `standardwebhooks.WebhookVerificationError` and return 401, so a failed signature check and an uninteresting event get different responses.